**Briefing: Rapid7 Platform MCP in the Claude marketplace**

Rapid7 Platform MCP is a plugin with a listing in the Claude marketplace on claude.com. The listing sums it up in one line, "The MCP for the Rapid7 platform", and states its purpose: it allows a user's AI product to connect to that user's Rapid7 data using a secure MCP gateway. An "Add to Claude" link accompanies the description.

**Size of the toolset.** The plugin lists ten tools, each under its own identifier. An identifier has two parts separated by a dot: a prefix that marks the group, followed by the tool's name. Two prefixes appear. Four tools carry `mcpidrcore`, and their names start with `mcp_idr_core_`. The remaining six carry `mcplogsearch`, and their names start with `mcp_log_search_`.

**The smaller group in full.** These are the four `mcpidrcore` tools:

```
mcpidrcore.mcp_idr_core_get_health_metrics
mcpidrcore.mcp_idr_core_get_investigation
mcpidrcore.mcp_idr_core_list_investigation_alerts
mcpidrcore.mcp_idr_core_list_investigations
```

The names divide evenly by verb. Two use `get`, one paired with `health_metrics` and one with the singular `investigation`. Two use `list`, one paired with `investigation_alerts` and one with the plural `investigations`. Three of the four names therefore refer to investigations, and `mcpidrcore.mcp_idr_core_get_health_metrics` is the single exception.

**Points to retain.** The plugin is for the Rapid7 platform, the connection to Rapid7 data runs through what the listing calls the secure MCP gateway, and the ten tools split four to six between `mcpidrcore` and `mcplogsearch`.